get-started is one of the two components of the Steadybit plugin in the Claude marketplace. According to the plugin's listing, its job is to get a user started with Steadybit. It applies right after the user connects Steadybit, or when the user asks to set up, try or get started with Steadybit, or asks what they can do with it. The component finds out where the user stands.